**Q: I'm about to have Claude build something with a lot of operators in TouchDesigner. Does the plugin have anything for working out the layout and order before building starts?**

It does. The TouchDesigner plugin for Claude includes a skill called td-build-planning, which exists to plan TouchDesigner builds. Its description lists four activities: scouting networks, deciding operators, allocating positions and phasing the work. The stated time to use it is before any multi-operator build, which matches your case. One other skill comes earlier still, since the plugin's td-general skill is meant to be loaded first on any TouchDesigner task, ahead of every other td- skill.